Priya, a platform engineer, wants one gateway process for her company's Claude Code sessions on their Kubernetes cluster. She wants it on nodes of its own, running an exact image build.

The Claude Code self-hosted Agent Proxy, which runners register through and their sessions pass through, has an example Deployment shaped this way. Saved as `agent-proxy-deployment.yaml` in the `agent-proxy` namespace, it runs one replica with the `Recreate` strategy and a 30-second termination grace period. It pins the image by digest. Its `nodeSelector` and `NoSchedule` toleration target a node pool that runs only the proxy. The relevant fields are:

```yaml
spec:
  replicas: 1
  strategy:
    type: Recreate
  template:
    spec:
      terminationGracePeriodSeconds: 30
      nodeSelector:
        <pool-label>: <pool-name>
      tolerations:
        - key: <pool-taint-key>
          operator: Exists
          effect: NoSchedule
      containers:
        - name: agent-proxy
          image: <your-registry>/agent-proxy@sha256:<digest>
```

Priya fills in the placeholders with her pool's label and taint and the `sha256:` digest that `docker push` printed. The image needs Claude Code v2.1.352 or later.